`/login` at the Claude Code prompt and `claude auth login` in the shell both sign you in again, and either one is the second step in fixing a login failure caused by a full network filesystem. The first step is making room: delete files you no longer need on the filesystem that holds `~/.claude`, or the directory you set in the `CLAUDE_CONFIG_DIR` environment variable. After that, use the shell command or the in-session one:

```bash
claude auth login
```